**A teammate told me that the Ocean Depths theme in Anthropic's theme-factory skill has a cream main background with navy text. Did they get that right?**

No, the theme assigns those roles differently. In Ocean Depths, which is defined in `skills/theme-factory/themes/ocean-depths.md` in the `anthropics/skills` repository, Deep Navy (`#1a2332`) is the primary background color. Cream (`#f1faee`) is the color listed for text. Your teammate is partly right on one point, because Cream has a second role: its entry reads "Text and light backgrounds." Cream can therefore serve as a light background, but the primary background is Deep Navy, and the palette does not list Deep Navy as a text color.